**What does `bleu_eval.py` measure in the claude-cookbooks summarization evaluation?**

The `bleu_eval.py` script implements the BLEU score, whose name stands for Bilingual Evaluation Understudy. BLEU measures the similarity between machine-generated text and reference texts. The script is one of three custom evaluations in the Promptfoo suite that comes with the summarization guide in Anthropic's claude-cookbooks repository, alongside `rouge_eval.py` and `llm_eval.py`. The suite's custom evaluations need two extra Python dependencies to run properly, which you install with `pip install nltk rouge-score`.